**Worked Example: Diagnosing a Cross Account BYOS Setup**

Suppose a developer has enabled BYOS (Bring Your Own Storage), the Zoom Video SDK feature that saves cloud recordings directly to an Amazon S3 bucket. The developer follows the BYOS guide in the partner-built Zoom plugin of Anthropic's knowledge-work-plugins repository, which prefers Cross Account Access to AWS access keys when possible. The developer enters an IAM role ARN in this format:

```
arn:aws:iam::YOUR_AWS_ACCOUNT_ID:role/ZoomArchivingRole
```

In the role's trust relationship, the developer sets the `sts:ExternalId` condition to the Zoom account ID, the step that the guide credits with preventing the confused deputy problem.

The first test session is recorded, and the upload fails. For that symptom the guide names invalid credentials as the cause and says to verify the access key or IAM role. This setup uses a role, so the role is the thing to examine. The guide recommends looking in AWS CloudTrail for `AssumeRole` or `PutObject` errors, and the developer runs its example command:

```bash
aws cloudtrail lookup-events \
  --lookup-attributes AttributeKey=EventName,AttributeValue=AssumeRole
```

Suppose the role is corrected and the next attempt returns "Permission denied". The guide ties this error to a different cause, missing S3 permissions, and its fix is to check that the IAM policy includes all required actions. The developer compares the policy with the object statement in the guide:

```json
{
  "Sid": "S3ObjectAccess",
  "Effect": "Allow",
  "Action": [
    "s3:GetObject",
    "s3:PutObject",
    "s3:DeleteObject"
  ],
  "Resource": "arn:aws:s3:::your_bucket_name/*"
}
```

The guide's policy has a second statement to compare as well, which allows `s3:ListBucket` and `s3:GetBucketLocation` on the bucket.